**Anthropic's products and Box's plans: two strands of one webinar**

The content of the Anthropic and Box webinar "AI agents in the Enterprise" can be sorted by company. One strand concerned what Anthropic had built, and the other concerned what Box was doing with AI agents.

**The Anthropic strand.** This material centered on a model and a product. The model was Sonnet 3.7, and the session showed the latest innovations with it in action. The product was Claude Code, which Anthropic called its first agent product. Claude Code was in research preview at that point, and its live demonstration was advertised as an exclusive first look.

**The Box strand.** Here the material centered on strategy and use cases. At the level of strategy, Box was reimagining its roadmap to concentrate on enterprise AI agents. At the level of use cases, Box was relying on Claude to power such agents for tasks that included metadata extraction and search.

**Topics tied to neither company by name.** Three further items on the webinar's agenda were general. They were the evolution of AI agents and their business impact, strategies for real-world implementation along with lessons learned, and best practices for deploying agents in an enterprise.